Samir builds the app for an appliance repair company, where technicians diagnose faults over video. A customer left a call midway and later opened the app through a link, and Samir needs that link to bring the customer back into the video session.

The Zoom plugin's Contact Center iOS examples handle this with a rejoin pattern. It implements the method that takes the opened URL, `application(_ app: UIApplication, open url: URL, options:) -> Bool`, and forwards that URL to the root view controller, here called `rootVC`:

```swift
func application(_ app: UIApplication, open url: URL, options: [UIApplication.OpenURLOptionsKey: Any] = [:]) -> Bool {
    return rootVC.handleRejoinVideoOpenURL(url)
}
```

The method does no rejoin work itself. The root view controller's `handleRejoinVideoOpenURL(url)` deals with rejoining the Zoom Contact Center video session, and its Boolean result is what Samir's method returns.